**Stray edits in an anthropic-sdk-python pull request**

An incidental `uv.lock` change, a round of formatting or a fix unrelated to the work at hand does not belong in the pull request where it happened to turn up. Contributors to the Anthropic SDK for Python are told to put such edits elsewhere. The instruction comes from CLAUDE.md, the contributor guide in anthropics/anthropic-sdk-python, whose rule for the scope of a pull request is one logical change per PR.